**Q: Did Anthropic do anything about Claude Code shelling out to `cat` and `grep` when it has its own file tools?**

Yes, in two releases. Claude Code 2.1.21 improved Claude to prefer the file operation tools Read, Edit and Write over their bash equivalents `cat`, `sed` and `awk`. Later, Claude Code 2.1.31 improved its system prompts to guide the model more clearly toward the dedicated tools Read, Edit, Glob and Grep in place of `cat`, `sed`, `grep` and `find`. The stated result of the 2.1.31 change was a reduction in unnecessary bash command usage. The lists differ slightly: the earlier one names Write and `awk`, while the later one names Glob, Grep, `grep` and `find`.